With around thirty open disputes at an energy company, a senior counsel finds that a text summary has become hard to take in, and he would like to sort cases by when each was last worked on.

The `/portfolio-status` skill in the litigation-legal plugin (Anthropic's claude-for-legal repository) anticipates this. It instructs Claude to offer a dashboard in two cases: when the portfolio has more than about 10 matters, or any time the user asks. The offer follows the entry `## Outputs → Dashboard offer for data-heavy outputs` in the plugin's `CLAUDE.md` file, and Claude is told to shape it for this output with three parts:

- counts by risk tier
- a timeline of upcoming deadlines
- a sortable matter ledger with status, conflicts check and last-touched date

His portfolio is past the threshold, so the skill calls for the offer. A colleague with six matters can get it by asking.